**I just deployed Claude apps gateway to Cloud Run and tried the `run.app` URL it gave me, but `/login` refuses it. Did the deploy fail?**

Not necessarily. A Cloud Run `*.run.app` URL resolves to a public address by default, and the `/login` private-network check rejects public addresses. Developers need a hostname that resolves privately, and there are two ways to provide one: an internal Application Load Balancer in front of the service, or internal-only ingress combined with private DNS for `*.run.app`. Cloud Run sets up neither of these for you.

Sign-in can only be verified once the gateway is serving on that private hostname. In the meantime, check the service's logs in Cloud Run to confirm that the container booted.